Nothing in a chess-coaching bot's code mentions thinking, so its author assumes that the bot's Claude Fable 5.2 calls run without it and that rewriting old moves in the history is harmless.

On Claude Fable 5.2, a Messages API request with no `thinking` key already runs with this configuration:

```json
{"type": "adaptive"}
```

Claude Fable 5.2 also has preserved thinking: each `thinking` block's `signature` records the system prompt, tools and earlier messages, and an edit to an earlier turn invalidates the blocks after it.

To measure such breaks, the author writes `"type": "adaptive"` out explicitly, adds `"block_binding": {"prefix_mismatch_behavior": "drop_block"}` beside it, and sends the beta header `thinking-binding-controls-2026-08-01`. Naming the type matches what the bot was already getting on this model. Type `enabled` is a 400 on Claude Fable 5.2.